**What has to happen between registering an encryption key and using it in a workspace?**

A script that has just registered a customer-managed encryption key (CMEK) through the Claude Admin API should not jump straight to the workspace. One call belongs in between: the key is validated by its ID, and only afterward does `workspaces.update` attach it with `external_key_id`. In the Anthropic Python SDK, that intermediate call is `client.beta.organization.external_keys.validate(key.id)`. The exception is Claude Platform on AWS, where validation does not exist as a step and the client is different.

```python
org = client.beta.organization
key = org.external_keys.create(
    display_name="prod-key", geo="us",
    provider_config={"type": "aws", "kms_arn": "arn:aws:kms:..."},
)
org.external_keys.validate(key.id)
org.workspaces.update("wrkspc_...", external_key_id=key.id)
```